**dd-checklist: Commercial Due Diligence**

The commercial workstream of dd-checklist, a private-equity skill in Anthropic's anthropics/financial-services repository, has six items. It starts with market size and growth, expressed as TAM/SAM/SOM (total addressable, serviceable addressable and serviceable obtainable market). Next come competitive positioning and market share, then customer analysis covering concentration, retention and NPS (Net Promoter Score). The remaining items are pricing power and contract structure, sales pipeline and backlog, and go-to-market effectiveness.